To make the difference between chat and the steps after it "visible, not theoretical", Anthropic runs one nonprofit workflow with Claude four ways. Grant writing comes first: a single input passes through Chat, then a Project, a Skill and a Connector, and the session stops each time to say what changed. A quicker pass with donor data analysis follows, meant to prove that the pattern carries over. Both demonstrations are part of the webinar "Claude for Nonprofits: Moving Your Workflow Beyond Chat".